**Which PHP SDK version first supported a given Claude model**

A developer checking when a model became supported in PHP can work backward from the model name. For `claude-sonnet-5-5`, support arrived on 2026-09-28 in release 0.52.0. For `claude-opus-5-5`, the date was 2026-09-22 and the release was 0.51.0. The pair `claude-fable-5-1` and `claude-mythos-5-1` came earliest, on 2026-09-01 in 0.46.0. These version numbers all refer to the Anthropic PHP SDK.